About 60 seconds is the longest Claude Code waits for a restarting background session when you try to enter its conversation from the shell. The wait arrived in v2.1.205, along with a status line that gives the reason, and it replaced a failure in earlier versions. The command with this behavior is `claude attach <id>`, part of the agent view feature that is in research preview.